"Installed by default" and "Required" are the two installation preferences for Claude Team and Enterprise organization plugins that also install the plugin in Claude Code, for users who sign in there with their Claude account. In Claude Code, the plugin's hooks, sub-agents and MCP servers run on the user's computer. A "Required" plugin can't be disabled in Claude Code, so review its hooks before giving it that setting.